**Two kinds of authorization in MCP**

Authorization between an MCP client and an MCP server is a separate concern from authorization between that server and a third-party service. The MCP authorization specification covers only the first. A mechanism for the second was designed to keep the two apart, to leave MCP authorization unaffected while operating inside its framework, and to follow the Security Best Practices on handling tokens. That mechanism is URL mode elicitation, an out-of-band browser interaction from Model Context Protocol proposal SEP-1036 (created 2025-07-22), which is Final and does not track later protocol changes.